**Q: I have a pile of old episodes in Descript and can't remember what's in half of them. Can Claude help me dig through them and write notes?**

With the Descript plugin for Claude, yes. Its search and summarize feature finds recordings in your Descript drive, summarizes what was said in them, and drafts show notes from the transcript. The plugin's tool list includes `search_drive`. You could ask Claude to locate an episode, tell you what it covered, and then write draft show notes for it.